**Copying notes between two terminals**

Ingrid runs two Claude Code sessions side by side. In one she is renaming database columns, and in the other she is building a reporting page that reads those columns. When the first session changes a name, she copies the detail and pastes it into the second window by hand.

Claude Code can carry the note for her. To pass a finding from one of your sessions to another, ask the first session's Claude to send it. Claude delivers it with cross-session messaging, the feature that passes a message between sessions you run yourself when they need each other's findings mid-task.

In the renaming session, Ingrid asks Claude to tell her reporting session that the column change breaks the query it is building on. Claude sends that message across.